How long should a server's proof of identity stay valid? An operations engineer for a moving-company quote site is choosing that number while the team adds login with Claude accounts, and a colleague suggests a full day for convenience.

In signing in with Claude, a beta feature, this proof is a client assertion: a short-lived JWT that the company's identity provider, such as AWS, Google Cloud, or Kubernetes, issues to the back end. The back end sends it to show that a request to `auth.claude.com` comes from the company's app.

A day is too long for two reasons. The lifetime has to stay within the issuer's maximum lifetime, which is 1 hour by default. And anyone who intercepts a client assertion can use it until it expires, so the engineer keeps the lifetime short.